Suppose a team wants its pull request review to happen every night, again whenever a deploy script asks for it, and also each time a new PR appears. Three separate configurations are not required. One saved configuration can hold all three starting conditions, because Claude Code lets several triggers be attached to the same cloud scheduled task. This research preview feature was previously known as routines.